**A trailing instruction that stops a server tool**

A Claude API response ends with `stop_reason` `tool_use` while a server tool call still has no result block. The application returns its client tool results and adds "Please be brief" below them in the same user message. That added text keeps the server tool from running. The message should hold one `tool_result` per client `tool_use` block and nothing else. Provided the error doesn't report an undefined tool, this is the explanation for `was found without a corresponding ... block`.